**Q: When the main Claude Code loop has already been given a subdirectory's `AGENTS.md`, what happens when a subagent reads a file in that directory?**

The answer depends on whether the subagent is a fork. Under the agents-md mod, a subagent that is not a fork receives the nested `AGENTS.md` at its own first `Read` under that directory, even though its parent's loop already had it. The engine behaves differently with `CLAUDE.md`: it does not hand such a subagent the nested `CLAUDE.md` again. A forked subagent matches the engine on both sides. This difference applies only in the modes that load `AGENTS.md`, `claude-md-or-agents-md` (the default) and `claude-md-and-agents-md`.